**I was told every finding in asset-comps needs a URL and a direct quote, with no exceptions. True?**

Not quite, because licensed records are handled differently. The waypoint schemas of the asset-comps skill in anthropics/life-sciences, which define the files holding the skill's resumable state, normally back a finding with `source_url`, `source_type` and a verbatim `quote`. Entries in `other_sources` add a `supports` field naming which field they back, such as `stage`, `next_milestone`, `mechanism`, `limitations` or `commercial`:

```json
{
  "supports": "[field the source backs: mechanism, limitations, commercial...]",
  "source_url": "[URL]",
  "source_type": "[type]",
  "quote": "[verbatim]"
}
```

For licensed records, the skill follows the `licensed` exception in `00-research-standards.md` in place of `source_url` and `quote`.